A technical writer adapting a plant's Claude instructions pauses over one sentence. Is it honest for the text to call the production report an overnight job when nothing in the package starts it?

The scheduling rules of Claude for Manufacturing, a plugin in Anthropic's claude-plugins-official repository, draw the line for skills, the markdown files that shape how Claude works. A skill may say it is safe to run unattended. It may also describe the run as overnight, because that is the intended cadence and it shapes correct behavior: the production-day boundary, the freshness banner and the fallback date range.

A skill may not claim that it schedules itself, and it may not report a scheduled run as having happened. "Chain 3 runs this overnight", a statement about the plugin's morning-report chain, describes the design. "I have scheduled the morning report" would be false, and no skill says it.